`tools:` is a named parameter of `createStream` in the Claude PHP SDK (v0.5.0+), used to pass tool definitions with a streamed request. `MessageAccumulator`, which assembles the final message from the events, supplies the tool input already parsed. Input that isn't valid JSON comes back empty, so it has to be validated before the tool runs.

```php
use Anthropic\Lib\Streaming\MessageAccumulator;

$stream = $client->messages->createStream(
    model: 'claude-opus-5-6',
    maxTokens: 64000,
    tools: $tools,
    messages: [['role' => 'user', 'content' => 'Check the stock level of item A-100']],
);

$accumulator = MessageAccumulator::forMessages();
foreach ($stream as $event) {
    $accumulator->accumulate($event);
}
```